All day, Claude Code asks Marcus to approve the same harmless lookups in his infrastructure repo. He has started jotting down the repeat offenders so he can write allow rules by hand some Friday.

The bundled `/fewer-permission-prompts` skill builds that list for him. It scans his transcripts for common read-only Bash and MCP tool calls, then adds a prioritized allowlist to the project's `.claude/settings.json`, which reduces the number of permission prompts.

```
/fewer-permission-prompts
```

It takes no arguments. Two details set its scope: the scan looks for read-only calls, and the allowlist is written to the project settings file. When Marcus wants to set approval rules himself, the Claude Code command for that is `/permissions`.